The MCP connector, one of Anthropic's server tools on the Claude API, is declared with the `type` string `mcp_toolset`, which has no `_YYYYMMDD` suffix. Its version travels in the `anthropic-beta` header. The available values are `mcp-client-2026-11-21`, `mcp-client-2026-09-15` and `mcp-client-2025-11-20`, and the one you send must be a value that your platform accepts.